Layer-by-layer diagnosis is the method for a failing request through an MCP tunnel on Claude Platform (research preview). It starts with the outbound connection to the tunnel edge, moves to the inner TLS from Anthropic to your proxy, and ends with routing and IP validation toward the upstream MCP server. One message from that final layer is `IP validation failed: <ip> is not a private address`, which the proxy logs when the upstream MCP server resolves outside the RFC1918 private ranges.